**Sizing the impact of a storage failure**

After a customer-owned storage bucket fails, the organization webhook event (Claude API, beta) identifies the bucket but names no workspace. Work it out from the other side: request the workspace list with the `anthropic-beta: efs-2026-10-01` header, setting `include_default=true`. Then search each workspace for the bucket's ID. The place to search is `inference_data_privacy`, in its `external_storage_id` fields.